**Custom tool results as a source of fetchable URLs**

Unless an agent's configuration says otherwise, URLs from the results of every custom tool may be fetched by its `web_fetch` tool. The Anthropic Terraform provider represents that unset state as null. Someone checking which custom tools contribute URLs for an agent listed by the `anthropic_beta_agents` data source looks under `items.tools.agent_toolset_20260401.configs.web_fetch` at this read-only attribute:

```
url_sources.client_tool_results
```